**Passing polled work items to the worker in a self-hosted TypeScript environment**

You can run your own loop over the work poller in the Anthropic TypeScript SDK and still let the beta worker serve each managed-agents session. The loop should run with `autoStop: false`, since the worker method you call stops the item itself. Take the identifiers from the `work` object that the poller yields, add the environment key, and convert a missing secret to `undefined`. These values form the argument of `handleItem`.

```ts
const worker = client.beta.environments.work.worker({ workdir: '/workspace', tools });
await worker.handleItem({
  workId: work.id,
  environmentId: work.environment_id,
  sessionId: work.data.id,
  environmentKey,
  workSecret: work.secret ?? undefined,
});
```